Nansen's plugin for Claude includes three feedback tools alongside its 13 data tools. Their names are `get_feedback_preferences`, `get_feedback` and `submit_feedback`. The Claude marketplace listing says these three are free, unlike the data tools, which use Nansen API credits. It also says the feedback tools cannot trade or move funds.